A boutique hotel's general manager has a pay range in mind for a front desk supervisor and mentions it while describing the job to Claude. She wants to know whether it can go into the posting as is.

In Anthropic's Small Business plugin, the job-post-builder skill has a field for this in its role intake, the Phase 1 step that collects details before research or writing. The compensation range field asks for the salary band if the user has one, and it tells Claude to flag that the range needs HR or legal sign-off.

The plugin itself does not provide financial, tax, legal or HR advice, and its outputs should be reviewed by the user and, where appropriate, a qualified professional. Had she left pay out, the skill would have Claude ask, since a wrong assumption about compensation costs more than a question.